At a property management company, a backend engineer is building a service that calls Claude from code to draft apartment listings. The leasing team has handed him a folder containing their writing instructions and reference files, and he needs to make it available to his service.

The folder is an Agent Skill: instructions, scripts and resources arranged around a SKILL.md file, which agents discover and load on demand. Installation differs across Claude's surfaces. Because his service runs on the Claude API, the way to install the skill is to upload it through the Skills API.

The other methods belong to other products. Placing a folder in `~/.claude/skills/` or `.claude/skills/` is how Claude Code installs skills, and uploading a zip file is how claude.ai does it. Once the upload through the Skills API is done, he tests the skill on real listings.